**Q: A coworker says to put Claude Fable 5.2 on every agent we run in Claude Managed Agents. Is it the standard pick?**

The recommended default is a different model. For a Claude Managed Agents agent config, start with `claude-opus-5-6`. Claude Fable 5.2, whose model ID is `claude-fable-5-2`, is the choice for the hardest long-horizon work.

The model is part of each agent config, alongside tools, skills and the system prompt, so you can decide agent by agent. An agent with an ordinary job, such as producing a spreadsheet or answering team questions, gets `claude-opus-5-6`. Reserve `claude-fable-5-2` for the agents whose tasks are both your most difficult and long-horizon.